Keeping written material consistent with an organization's brand voice and guidelines can mean either drafting it or checking a draft that already exists. For headlines, articles, website copy, calls to action, meta descriptions, social posts and emails, the Agility CMS plugin in the Claude marketplace assigns both the writing and the reviewing to a single skill, which is called brand-voice.